**What the permission request handler sends**

The permission request handler in a Claude Code channel (an MCP server relaying tool approvals, in research preview) formats the prompt for its platform and puts `request_id` verbatim into the reply instructions. In this TypeScript excerpt, `params` holds the request fields and `send()` is the channel's own outbound function:

```ts
send(
  `Claude wants to run ${params.tool_name}: ${params.description}\n` +
  `${params.input_preview}\n\n` +
  `Reply "yes ${params.request_id}" or "no ${params.request_id}"`,
)
```

Treat `description` and `input_preview` as untrusted text. Team and Enterprise organizations must explicitly enable channels.